**Did the Claude Code session recover or stall?**

After Claude Code gives up on a request and logs an `api_error` event, the session may continue or it may stall. The evidence of recovery is a completed request afterward in the same session's main conversation. In `claude -p` and Agent SDK sessions, that conversation has `query_source` set to `sdk`, while in interactive terminal sessions the value begins with `repl_main_thread`. With OpenTelemetry events grouped by `session.id`, look for a subsequent `api_request` event that carries no `request_status`.